**I'm new to this. I've got a Linux app on the Zoom Video SDK and I want text of what people say in a session. Is there a standard way to wire that up?**

The Zoom plugin, a partner-built plugin in Anthropic's knowledge-work-plugins GitHub repository, has a Video SDK skill whose Linux transcription example lays out a typical pattern in three steps. First, capture raw audio for each user, if that is supported. Second, feed the captured audio to ASR, which stands for automatic speech recognition and is the stage that turns speech into text. Third, post the results back through chat or an external UI. That last step is optional, so the core of the pattern is audio capture followed by ASR.